A university IT team generates a monthly report of when staff finished their Claude courses. The script looks for a finish date on every record, throws a missing-key error on some, and prints empty cells for others.

In a Claude Academy enrollment from the Admin API, the finish date is `status.completed_at`, a UTC time inside the `status` object. Only a status whose `type` is `completed` has this field. An unfinished enrollment omits it entirely:

```json
"status": {
  "type": "in_progress"
}
```

On a `completed` status the field can still be `null`, which means the date isn't known. The script needs two checks. It first tests that `status.type` is `completed`, and then it tests `completed_at` for `null`. A completed enrollment with a `null` date still counts as finished and can be labeled "date unknown" in the report.